An app that catalogs vintage vinyl records still runs on `claude-opus-4-6`. Its developer wants seller descriptions converted into JSON with fixed fields and assumes that an upgrade to a newer Opus model has to come first.

No upgrade is needed for this. Structured outputs, the Claude Platform feature that makes a response follow a JSON schema sent with the request, are supported on `claude-opus-4-6`. The full set of Claude Opus models that support the feature has seven IDs:

- `claude-opus-5-6`
- `claude-opus-5-5`
- `claude-opus-5`
- `claude-opus-4-8`
- `claude-opus-4-7`
- `claude-opus-4-6`
- `claude-opus-4-5-20251101`

The last entry is the only one written with a date suffix. In the Python SDK, the developer can keep `model="claude-opus-4-6"`, call `client.messages.parse()` with a Pydantic model in `output_format`, and move to any other ID on the list later with the feature still supported.